The maintainer of a real estate listing service uses a bot that merges every minor dependency update without review. He assumes a minor release can never break a build, and he wonders whether the Anthropic Go SDK, which his service uses to call Claude, is safe under that rule.

The Anthropic Go SDK generally follows SemVer, the semantic versioning conventions, and takes backward compatibility seriously. Still, two kinds of backward-incompatible change may ship in a minor version. The first kind touches library internals that are technically public but are not intended or documented for external use. The second kind covers changes that aren't expected to affect the vast majority of users in practice.

His service does call one exported helper that he found by reading the library's code. He checks whether it is documented for external use, and he has the bot run his tests before merging minor SDK updates.